**Incident review: a fallback banner that was reported a turn late**

*Background.* A support assistant on the Claude API runs on Claude Fable 5.1 and replays its thinking blocks. Preserved thinking keeps such blocks valid only while the conversation before them is unchanged. When the primary model is unavailable, the service falls back to an older model:

```python
if primary_unavailable:
    session.model = FALLBACK_MODEL
    session.system += "\nYou are running in fallback mode."
```

Recovery code reset `session.model` but left `session.system` as it was.

*Timeline.* The fallback turn succeeded, with `model_binding_mismatch` on earlier thinking. Fallback and router code, like model IDs picked per turn, is the normal origin of that result, so nobody looked further. When traffic returned to Claude Fable 5.1, the request broke with `system_rerendered`, and the on-call engineer suspected the recovery deploy.

*Cause.* The banner was the edit. A re-rendered prompt or tool list that outlives a model switch breaks preserved thinking, and so does thinking stripped at the switch. Depending on what changed, the report is `system_rerendered`, `tool_set_changed`, `tool_schema_changed` or `predecessor_missing`. The delay was expected behavior: an edit made together with a downgrade is reported only on the next Claude Fable 5.1 turn.

*Rejected proposal.* One engineer suggested a fixed prompt for each model, validated by diffing consecutive requests. Reviewers pointed out that with per-model prompts such a diff gives wrong answers in both directions, flagging pairs that the API accepts and passing pairs that it rejects. Only probing the API would settle each case.

*Resolution.* The banner line was deleted, so the fallback changes only the model. The team added a test against the API that goes from Claude Fable 5.1 to the fallback model and back again.